Choosing an action and performing it happen in two separate places when Claude works on files through the Claude API. The choice is Claude's and arrives as a tool use request naming `view`, `str_replace`, `create` or `insert`. The reading, replacing, creating or inserting is then done by code that the developer writes and runs in their own environment. This arrangement follows from the design of the text editor tool, which is a client-side tool.